Preparing a memo on whether AI features keep newcomers around, a growth analyst needs an example with before-and-after numbers for both the first week and the first month.

The Claude customer case study on Bubble, a no-code app development platform, supplies one. Bubble's team began with a page generator. It then built a Claude-powered AI app generator, which created full working apps from prompts. According to the case study, the results after that launch were immediate: the first-week activation rate doubled, and twice as many users were still active at the end of their first month. The analyst should attach both figures to the app generator's launch, not to the earlier page generator, and should present them as Bubble results reported in the case study.